A developer has just cloned the official Ruby SDK for the Claude API onto a new laptop and wants to get from a fresh checkout to a change he can push with confidence. CLAUDE.md in anthropics/anthropic-sdk-ruby names the scripts for each step:

```
./scripts/bootstrap
./scripts/test
./scripts/lint
```

`./scripts/bootstrap` installs the bundle. `./scripts/test` starts the mock API server and runs the suite; the mock is `./scripts/mock`, and it needs Node, so he has to have Node on the laptop. `./scripts/lint` should be run before pushing, because it is exactly what CI, the project's automated checking, runs.

While he works on one area he can skip the full suite and run a single test file, putting its path in place of the ellipsis:

```
bundle exec rake test TEST=test/anthropic/…_test.rb
```